**`report_progress` and `PROGRESS_EVERY`**

`report_progress` is a background asyncio task inside `run_team` in the Python Claude Cookbook notebook "Multi-agent teams under latency pressure and budgets" (September 18, 2026). Every `PROGRESS_EVERY` seconds it prints the team's elapsed seconds, how many agents have the status "active" or "waiting", and the total task-tool calls so far. A value of `None` or `0` disables the lines.

```python
async def report_progress() -> None:
    while PROGRESS_EVERY:  # None or 0 turns the progress lines off
        await asyncio.sleep(PROGRESS_EVERY)
        running = sum(s in ("active", "waiting") for s in hub.status.values())
        print(
            f"[{round(clock.elapsed):>5}s] {running} agent(s) running, "
            f"{total_calls(hub)} tool calls"
        )
```